Lena administers software for a company's legal department. A lawyer asks her how Claude passes a difficult contract question to the AI assistant inside their legal platform, and whether the exchange can continue after the first question.

Their platform is Chamelio, which has its own AI legal agent, and the Chamelio connector for Claude lets Claude hand complex questions to it. Three of the connector's tools are for working with that agent:

- `ask_chamelio_agent`
- `follow_up_with_chamelio_agent`
- `respond_to_agent_approval`

Lena can point to the second name when answering the lawyer's question about continuing the exchange. The work that goes to the Chamelio agent includes multi-contract questions and comparisons. These three tools, like every other tool in the connector, run as the signed-in Chamelio user.